Tineo's Claude plugin lists tools beyond its flight and friend groups. They include assistant_airbnb_search_trip, assistant_airbnb_search_user, audit_travel_documents, batch_segment_create, diagnose_failed_import, generate_packing_list, get_day_of_travel_brief, get_travel_stats, affiliate_program_catalog, discover and fetch. Tineo is a travel-planning service that needs an account, and changes made through it update the Tineo itinerary without booking anything with travel providers or charging a card.